**A brief status, then back to work**

A few words about the current activity, followed by more work: those are the two things Anthropic's example asks of a Claude agent that has gone quiet during tool calls. The exact wording is "The user hasn't heard from you in a while: say in a few words what you're doing, then continue." The Python code stores it as `REMINDER` and delivers it as a turn-scoped system message, a beta message type whose instruction applies until the next user message:

```python
messages.append(
    {"role": "system", "content": REMINDER, "clear_at": "next_user_message"}
)
```